A helpdesk lead receives a note saying, "Keep Claude out of anything tagged Board Papers." She opens the settings of Claude Desktop's local Microsoft 365 connector, which can block content by Microsoft Purview sensitivity label, and finds that it wants an identifier instead of the label's name.

The connector's list identifies each label by GUID. To look them up, she connects to Security & Compliance PowerShell and runs:

```powershell
Get-Label | Format-Table DisplayName, Name, Guid
```

The table shows each label's display name next to its GUID, which is the value to enter in the list.

If Board Papers has sublabels, such as Draft and Final, entering the parent's GUID isn't enough. Listing a parent doesn't block its sublabels, so she adds the GUID of each sublabel that should be blocked.